**The Choose a model menu in Claude Desktop on third-party (3P)**

The **Choose a model** menu sits under the model list in the in-app configuration window of Claude Desktop on third-party (3P). In version 20.12914.0 or later, it lists Claude models by name even before the administrator runs **Test model discovery**. Three setups are excluded from this: Amazon Bedrock Mantle, AWS GovCloud Regions, and a single region of Google Cloud's Agent Platform. When a gateway has its own names for models, the administrator should add the models that the test found instead of the prelisted ones.